Suppose a vendor's terms allow it, by default, to train on whatever is sent through its API, and the agreement does not confirm an opt-out. Customer support messages could then end up as training data. An AI impact assessment that spells out this kind of contract gap says something a bare "Vendor risk" label cannot, since that label is circular. The illustrative comparison belongs to the aia-generation skill in the ai-governance-legal plugin of Anthropic's claude-for-legal repository.